Greeting-card verses are short, and so is the eval that scores them for a stationery shop's Claude API app. The developer asks why he should bother with a structured search when testing everything looks affordable.

On price alone he has a point. The model × effort staircase walk visits roughly (tiers + effort notches) cells of a grid instead of (tiers × effort notches), but on a cheap eval the skipped cells save little. One measured program's full grid cost about $20 all-in.

What the walk mainly gives him is discipline that can be pre-registered. He lays out tiers as rows and effort notches as columns, records the quality floor and the top-left entry cell, and names the assumption that quality rises with tier at fixed effort, all before any score exists. The $20 figure belongs to that one program, so his own total may differ.